**My approval prompt popped up while Claude's text was still coming in. Is that expected, and are the other checks intact?**

Expected, if you turned on early start. That mode, enabled with `run_tools_eagerly=True` and `stream=True` on the tool runner (TypeScript: `runToolsEagerly: true` and `stream: true`), lets a call to the beta browser or computer toolset begin mid-response. The Python and TypeScript SDKs still call your URL policy, your file policy and `confirm`, the approval callable, before a call runs. What shifts is the timing: `confirm` can be invoked while the response is streaming. Once a call passes and starts, it can't be taken back, even if the response is later cut off.